When an RBAC Group (a role-based access control group) was created, when it last changed and what its ID is can all be read from the Anthropic Terraform provider, though none of these can be set in a configuration. The two times come as RFC 3339 timestamp strings in `created_at` and `updated_at`, and the ID comes in `id`. Together with `role_ids` and `source_type`, they make up the read-only attributes of `anthropic_beta_rbac_group`.